**Translating a Claude API error handler from PHP to Ruby**

Moving a handler between the Anthropic PHP and Ruby SDKs keeps its logic: the unknown-model case (404) first, the rate-limit case (429) second, and the status base class last. What changes is the keyword, the namespace and the suffix, from `Exception` to `Error`. The PHP names come from `Anthropic\Core\Exceptions`.

| Position | PHP | Ruby |
|---|---|---|
| 1 | `catch (NotFoundException)` | `rescue Anthropic::Errors::NotFoundError` |
| 2 | `catch (RateLimitException)` | `rescue Anthropic::Errors::RateLimitError` |
| 3 | `catch (APIStatusException)` | `rescue Anthropic::Errors::APIStatusError` |